`claude_chat_snapshot_created` is a Claude Compliance API activity, returned by `GET /v1/compliance/activities`, that records a user creating or sharing a chat snapshot. Two string fields are required on it: `claude_chat_id` for the chat and `claude_chat_snapshot_id` for the snapshot. Neither is optional or nullable on this activity type, so each creation record connects a snapshot to a chat.